Picking up the rotation mid-incident, an oncall engineer scans a posted chart for some stamp saying its numbers were double-checked. She sees nothing of the kind on the image and wonders where to look.

The place to look is the message. The claude-tag-oncall plugin for Claude Tag requires, in `references/charts.md`, an adversarial re-derivation before any oncall chart uploads: headline numbers and other claims are derived again from the raw rows rather than from the chart. The reference says to state that this pass ran in the message, where the skill's format has room for it, and never on the chart itself.

An image without such a note is therefore following the rule. The statement in the text is conditional on the skill's format having room for it.